**What error code do I catch when Claude Fable 5.2 declines a request?**

*I'm wrapping calls in error handling and assumed a safety block comes back as a 4xx.*

It doesn't arrive as an HTTP error. Claude Fable 5.2 runs safety classifiers, and when they decline a request the status is HTTP 200. You recognize the refusal from the response body, which carries:

```
stop_reason: "refusal"
```

Alongside it is a `stop_details` object, which names the policy area that was triggered. A handler that looks only at status codes will therefore see a success. Inspect `stop_reason` on your Claude Fable 5.2 responses, and read `stop_details` when you need to know which policy area caused the decline.